"Introduction to Evals," the Claude Academy course, includes a reading exercise in three of its four main lessons. Learners look at the code, prompt, or workflow file of Meridian, the course's fictional engineering consultancy, and find the line that does each job. The course provides no script to download. Afterwards, learners build their own eval, a test on their own cases, the same way Meridian did.